**Out of budget and unable to say "stop"**

A podcast platform summarizes a customer's whole back catalog under a spending cap. The job hits the cap, the customer clicks Cancel, and the message to the agent fails with 400.

The job is a workflow run in Claude Managed Agents (beta): a background program, written by the agent, that runs many other agents. At the session's budget, open runs pause and the session can report `idle` with `budget_reached`. While it does, every `user.message` returns 400 until the budget is raised or removed. That change has to come before asking the agent either to stop or to continue its runs.

Changing the budget has a side effect for a Cancel button: raising or removing it also resumes the runs that the budget paused. Runs that an interrupt also paused are the exception. To restart those, send a `user.message` asking the agent to continue its runs.